The Anthropic SDK and a Claude API credential are both prerequisites for building support ticket routing with Claude. The SDK has to be installed before the work begins. For the credential, two example options correspond to two settings: Workload Identity Federation for a service, and CLI (command-line interface) sign-in for a developer working on their own machine. Those two are given as examples of a suitable credential.